The `dpa-review` skill in Anthropic's claude-for-legal repository asks Claude, when reviewing a Data Processing Agreement with cross-border transfers, to determine which transfer mechanism is required or available for each origin/destination pair. It names several mechanisms as examples: Standard Contractual Clauses (SCCs) together with their applicable version and module, the UK Addendum or IDTA, BCRs, and derogations. The skill introduces these with "e.g.", so they illustrate the kind of mechanism Claude should look for.